Lucía has a working text chatbot for a garden center, and customers keep asking to attach pictures of their plants. Her messages to Claude have so far held only text, and she is unsure where a picture would go.

With the Claude API, a picture travels in an image block, placed in the user message alongside text blocks. The image block has the type `image` and a `source` object that gives the encoding, the media type and the data. In Python, the blocks of the user message look like this, where `image_bytes` is the base64-encoded string of the PNG file:

```python
blocks = [
    {
        "type": "image",
        "source": {
            "type": "base64",
            "media_type": "image/png",
            "data": image_bytes,
        }
    },
    {
        "type": "text",
        "text": "What do you see in this image?"
    }
]
```

Lucía sends both blocks in one user message, and Claude answers with a text block containing its analysis.